Good news and bad news arrived together for a running-coach app on Claude Haiku 5.5. A patch moved the athlete's weekly mileage out of the regenerated system prompt, and the history edit vanished from the request comparison. The app's quality eval, however, scored differently afterwards.

The patch is a preserved-thinking fix. On the Claude API, a `thinking` block stays valid only while the system prompt, tools and messages before it are unchanged, and `prefix_diff.py` prints one attribution line per edit. Clearing the line is necessary, but it doesn't settle the matter. A fix that clears its attribution line yet moves the eval is recorded and reverted. The one exception is a change made for safety, which is recorded and stays.

The mileage patch wasn't made for safety, so the team notes the result and backs it out. Because it covered a single cause, the revert is clean.